**Hundreds of tool calls, one context window**

Writing a research report can take an AI agent hundreds of tool calls. Every call lengthens the agent's conversation, and so does every result that comes back. All of it must still fit in Claude's context window. For long-running work of this kind, the Claude API offers server-side compaction, which trades the older messages for a much shorter summary from Claude so the task can continue. The feature is in beta, enabled by sending the `compact-2026-09-04` beta header.